A platform engineer at a shipping firm receives a vague request to "get things ready" for an agent-run modernization and wants a concrete list.

Step 4 of Anthropic's guide "How to prepare for AI-driven code modernization projects" provides one. The environment needs a dedicated remote host for running the workflow, with the codebase and other relevant sources reachable by Claude. It needs test capacity as required by the certificate, the conditions every change must meet. It should also include anything that strengthens the certificate: production telemetry, a prod-parallel setup, or production data for replay.

One prerequisite concerns people. Other teams that depend on the codebase must agree on how they take part, such as signing off on the certificate or reviewing under the promotion policy (the tiered review path), with reviewer time set aside.